**Prefill (partial assistant message) for JSON**

Prefill means ending a request with a partial assistant message that Claude continues. The Claude Cookbook recipe "Prompting Claude for JSON mode" (March 3, 2024) uses it to remove the preamble before the JSON. The cost is that Claude can no longer do chain-of-thought reasoning before the JSON begins. Only the legacy Claude Haiku 4.5 accepts prefill; Claude Opus 5.5, Claude Sonnet 5.5, Claude Fable 5.1 and Claude Haiku 5.5 return a 400. In the Python SDK:

```python
from anthropic import Anthropic

client = Anthropic()
message = client.messages.create(
    model="claude-haiku-4-5",
    max_tokens=1024,
    messages=[
        {
            "role": "user",
            "content": "Give me a JSON dict with names of famous athletes & their sports.",
        },
        {"role": "assistant", "content": "Here is the JSON requested:\n{"},
    ],
).content[0].text
```